An engineer supporting a finance team is checking why a request to TRES Finance looks wrong. Out of habit he wrote a field name with underscores, and he wants to know what the plugin expects and where its calls are sent.

The tres-cost-basis skill, part of the TRES Finance plugin for Claude Code, requires the TRES Finance MCP connector. All of its calls go through that connector's MCP server, named `user-tres-finance`.

The skill also sets a strict naming rule: all variable keys and nested input fields must use camelCase. Its own example is `assetClassId`, not `asset_class_id`. The same style appears in the variables for a strategy update:

```json
{
  "defaultStrategy": "FIFO",
  "strategyPeriods": [
    {
      "startDate": "2024-01-01T00:00:00Z",
      "endDate": "2024-12-31T23:59:59Z",
      "strategy": "LIFO"
    }
  ]
}
```

Nested fields such as `startDate` and `endDate` follow the rule just as the top-level keys do.